**Q: Long session in Claude Code, memory getting tight. Can I free up room without it forgetting what we did?**

Run the `/compact` command:

```
/compact
```

It manually starts compaction, the process Claude Code also runs automatically near the limit of its context window (Claude's finite working memory). Everything up to that point gets compacted: important details are summarized and unnecessary tool call results are dropped. You regain space, and Claude keeps a memory of what you worked on.

That memory is a summary rather than a full record. As with automatic compaction, details can be lost. The command differs from `/clear`, which removes everything and leaves Claude with no memory of the previous session.